`--max-items` is a global flag of the Anthropic CLI (`ant`) that caps the total number of results returned from the Claude API's list endpoints, which `ant` paginates automatically. It is distinct from `--limit`, which only sets the server page size.

```sh
ant beta:agents list --max-items 10 --format json
```

This command returns at most 10 agents overall. The explicit format matters at a terminal, where a list otherwise opens the interactive `explore` view, which ignores `--max-items`.